A supply-chain compromise inside a sandbox image that you host yourself for Claude Managed Agents, a beta feature, goes unseen by Anthropic. The reason is that the image and the runtime are never inspected by Anthropic, and image quality and runtime hardening are among the responsibilities you own when self-hosting. This limit of the shared responsibility model is that Anthropic cannot verify your worker build.